A travel-review site is moving from pass-or-fail screening to a 0 to 3 score from Claude. The developer needs to know what reply to request and which fields might be absent for harmless reviews.

Anthropic's Python risk-level example for content moderation closes its prompt with this format:

```
Respond with ONLY a JSON object, using the format below:
{
  "risk_level": <Numerical field denoting the risk level>,
  "categories": [Comma-separated list of violated categories],
  "explanation": <Optional. Only include if risk level is greater than 0>
}
Do not include markdown formatting or code fences in your response.
```

Inside a Python f-string, those braces are written doubled. Once the reply is parsed into `assessment`, the code reads:

```python
risk_level = assessment["risk_level"]
violated_categories = assessment["categories"]
explanation = assessment.get("explanation")
```

The numeric `risk_level` and the `categories` list are indexed directly. Only `explanation` is marked optional, requested when the level exceeds 0, so it is fetched with `.get`. For a no-risk hotel review without that field, `explanation` becomes `None`.